Researchers at a market-analysis firm report that they hit their usage limit in Claude Desktop much earlier than before, mostly during long tasks. The administrator of the third-party (3P) deployment hasn't touched the limit and suspects a fault.

The counting changed, not the configured number. In Claude Desktop v19.9903.0 (2026-12-10), the 3P setting `inferenceMaxTokensPerWindow` began including all output of each model call while Claude is working. Calls made by subagents count too. As a result, people reach the limit sooner in long tasks.

The researchers' experience is therefore the expected effect of the update. The administrator reviews the value of `inferenceMaxTokensPerWindow` with the new counting in mind and decides whether the figure chosen under the old method still suits long tasks that use subagents.